**Q: Claude Desktop says "HIPAA configured", so we're on the unified configuration now, right?**

Not necessarily. Two configurations exist: the unified HIPAA configuration, an organization setting on Claude Enterprise plans, and the earlier HIPAA configuration for Claude Code (local mode) and Cowork (local mode). Claude Desktop displays an identical **HIPAA configured** label for both, so the label doesn't confirm that the unified one is applied.

For that, ask an Owner to open **Organization settings > Data and privacy** and look for a **Unified HIPAA configuration** row with a check mark. The row can be missing even when your organization has the unified configuration. In that case, ask your Anthropic account team, or Anthropic Support if you don't have an account team.